**Why are there two groups of short-lived token settings, `assertion` and `exchange`, in self-hosted Claude Managed Agents? Do I fill in both?**

They match the two steps that the server can take when `inference.credentials.supplier` is `oauth_exchange`. Step one always happens: the server calls an HTTP callback, at the address in `inference.credentials.assertion.url` (required), and gets back a signed assertion. Step two is your choice. If you configure `inference.credentials.exchange`, the server trades that assertion for a token at an OAuth token endpoint.

You can drop the whole `exchange` group. In that case, the callback's output goes to the model gateway as the credential. So fill in `exchange` only when the gateway needs a token from your OAuth endpoint. All of this applies to the `gateway` inference provider.